**Will importing my telemetry destination cut off its authentication?**

*Nervous about this one. Our `anthropic_beta_telemetry_destination` sends an API key header to our observability platform, and the HCL that Terraform generated has no headers at all.*

The imported destination keeps the request headers that it sends, including your observability platform's API key. What's missing is only the `headers_wo` argument in the generated configuration. The API never returns header values, so the Anthropic Terraform provider has nothing to write there.

If you want Terraform to manage those headers, set two arguments together: `headers_wo` with the header values, and a new `headers_wo_version`. Both changes must go out in the same apply.